Adding `deny_message` to a `user.tool_confirmation` event in Claude Managed Agents attaches a reason to a refusal. The field is optional and goes only with `result: 'deny'`, so an allowing confirmation leaves it out. Its text is passed back to the agent, which lets the model learn why the call was rejected. This TypeScript example refuses a call whose `evaluated_permission` was `'ask'`:

```ts
await client.beta.sessions.events.send(session.id, {
  events: [{
    type: 'user.tool_confirmation',
    tool_use_id: event.id,
    result: 'deny',
    deny_message: 'Wrong directory. Use the build folder.',
  }],
})
```